**Q: I thought Rust users had to hand-roll HTTP calls for Claude in Microsoft Foundry. Is there really no crate for it?**

There is one. Anthropic's Rust SDK supports Foundry through the `foundry` feature of the `anthropic` crate. Add it along with `tokio`, enabling the `macros` and `rt-multi-thread` features:

```bash
cargo add anthropic --features foundry
cargo add tokio --features macros,rt-multi-thread
```

To authenticate with Microsoft Entra ID, add three more crates, which bring in the Azure Identity library and `anyhow`:

```bash
cargo add anyhow azure_core azure_identity
```

The Azure crate names use underscores, not hyphens. Direct HTTP requests remain a valid way to call Claude in Foundry, but Rust developers aren't limited to them.